Keep streaming or stop? A Go client following live events from a Claude Managed Agents session faces that choice whenever the session reports idle. It stays on the stream if the session requires action, and replies to every paused tool call at that call's own event. All other stop reasons end the loop labelled `tail`.

```go
if event.StopReason.Type != "requires_action" {
    break tail
}
```

The test sits in the type switch case for `anthropic.BetaManagedAgentsSessionStatusIdleEvent`, and the deciding field is `StopReason.Type`.